**Are Claude Tag `path_patterns` prefixes, globs, or something else?**

They are RE2 regular expressions. Each one in a Bundle domain entry is compared with the request's decoded path, without the query string. A pattern can match anywhere in the path, so it acts as a prefix only if you start it with `^`:

| Pattern | `/docs` | `/docs-old` | `/private/docs/plan` |
| --- | --- | --- | --- |
| `/docs` | Matches | Matches | Matches |
| `^/docs/` | No | No | No |

`^/docs/` matches paths under `/docs/` and, as the table shows, leaves out `/docs` itself. The field sits inside `match` in the Claude Tag API, which is in beta for Claude Enterprise organizations only.